**Which Activity Feed events should I check when reconciling a missing file?**

*So far I filter the Compliance API feed on `claude_file_uploaded` and `claude_file_deleted` only.*

Add `claude_chat_deleted` to your `activity_types[]` filter and look for the chat that held the file. Files that are deleted along with a chat get no `claude_file_deleted` activity, so the chat's event may be the only record of the delete.

One gap remains after that change. When your organization's retention policy deletes a chat, the Activity Feed records no `claude_chat_deleted` activity either. A file can therefore return 404 with neither delete event in the feed, and the absence of both events does not show that the file still exists.